Management consulting firms, private equity firms and hedge funds can draw on workforce data when making critical business decisions. One company that supplies them with such insights turns billions of workforce data points into material for decision-making, running Claude through Amazon Bedrock on AWS to do so. The company calls its field Organizational Decision Intelligence (ODI). It is Aura Intelligence, a small North American software firm profiled in an Anthropic case study.